Tomás is studying for a licensing exam and unlocks his iPhone a dozen times a day just to check his study streak. The streak lives in a custom widget that Claude for iOS made for him in a chat, a feature in beta on the Pro, Max, and Ultra plans.

Putting the widget on the Lock Screen saves him the trip to the Home Screen. He does this:

1. Touch and hold the Lock Screen.
2. Tap "Customize."
3. Tap the area above or below the clock.
4. Choose "Claude."
5. Add "Widgets."

Then he taps the widget he just added to choose which one it shows, and picks the streak.

Not every custom Claude widget has a Lock Screen version. If the streak widget lacks one, Tomás asks Claude to add it.